**Q: I've moved my Confluence Cloud scripts to the newer API, so I assumed search would sit under `/api/v2/` along with everything else. Isn't that where CQL queries go?**

No, CQL search belongs to the v1 API. The `confluence-api` skill reference in Anthropic's `claude-tag-plugins` repository describes two versions of the Confluence Cloud REST API, each with its own path prefix. The v2 API is under `/api/v2/`, and endpoints such as `GET /api/v2/pages` live there. The v1 API is under `/rest/api/`, and it covers the legacy endpoints and CQL search.

Both prefixes are appended to the same base, your site's `/wiki` root, such as `https://your-domain.atlassian.net/wiki`. A script that lists pages through v2 and also runs CQL searches therefore uses both prefixes.